Priya, a data engineer, wants to condense very long reports with Claude piece by piece, but the sample code she found is built around subleases, and she asks which part to swap. The place is the per-chunk step of `summarize_long_document`, the Python meta-summarization function in the Claude Cookbook guide "Summarization with Claude" (August 7, 2024). Meta-summarization summarizes chunks of a text one at a time and then merges those summaries. The function begins like this:

```python
def chunk_text(text, chunk_size=2000):
    return [text[i : i + chunk_size] for i in range(0, len(text), chunk_size)]

def summarize_long_document(text, max_tokens=8192):
    chunks = chunk_text(text)
    chunk_summaries = [
        guided_sublease_summary(chunk, model="claude-haiku-5-5", max_tokens=max_tokens)
        for chunk in chunks
    ]
```

`guided_sublease_summary` prompts Claude for a lease summary in six fixed sections. Any other summarization function, such as the guide's `basic_summarize`, can take its place inside the list comprehension. A final call to `claude-sonnet-5-5` then combines the chunk summaries.